"What should gardeners see while the planting plan is being worked out?" asks the product manager of a landscape design app. The app streams Claude's answers through the Messages API, and users currently look at a blank panel until the first sentence arrives. They want a sign of progress and have no interest in reading the reasoning.

This matches thinking titles, short status lines that say what Claude is working on. They suit streamed responses where users wait with no text while Claude thinks. The feature is in beta: set `thinking.display` to `"titles"` on the streamed request and send `thinking-display-titles-2026-12-01`.

Two other goals call for other features. If the manager wanted gardeners to see the reasoning, the app would show a summary of the thinking. If the app used tools and wanted only the notes between tool calls, it would use progress updates.